A data pipeline auditor treats every Claude response as a final answer, so some workers quit early and others hand back cut-off text with no warning.

The subagent loop in Claude's Python orchestration-mode example, where each subagent handles one subtask of a parallel fan-out, checks `stop_reason`, the response field that says why the turn ended. It first appends the assistant content to the messages. For `pause_turn` it sends another request. For `tool_use` it goes on to run the requested tools. Any other value ends the subagent with the text blocks joined together, and `max_tokens` adds a truncation warning.

```python
messages.append({"role": "assistant", "content": response.content})
if response.stop_reason == "pause_turn":
    continue
if response.stop_reason != "tool_use":
    text = "".join(
        block.text for block in response.content if block.type == "text"
    )
    if response.stop_reason == "max_tokens":
        text += "\n\n(warning: subagent response was truncated at max_tokens)"
    return text
# tool_use: run the tools
```